A data analyst working through an inventory-agent exercise wants to check the agent's restock numbers by hand. To do that, she has to know which files the stock count, the threshold and the sales rate come from.

The reorder-policy skill in Anthropic's StockPilot workshop (Code with Claude 2026) spells this out for Claude. `on_hand`, the units in stock, comes from the SKU's latest row in `/mnt/user/data/stock_levels.csv`, summed across warehouses unless the task is about a specific warehouse. `reorder_point`, the level that `on_hand` is compared against, comes from `/mnt/user/data/products.csv`. `avg_daily_sales` is the mean of `units_sold` over the last 14 days in `/mnt/user/data/sales_history.csv`. To match the policy, she adds up all warehouses for a general question, uses one warehouse's figure for a warehouse-specific question, and averages only the most recent 14 days of sales.